Turning meeting notes, a report or an existing conversation into a finished presentation is something Claude does from outline through wording to the layout of each slide. A request like "Turn these meeting notes into a five-slide deck for my team meeting" yields a deck whose slides can be edited one by one on desktop or web and filled with the user's own images. It can be presented inside Claude or exported as PowerPoint or PDF. This is Claude Slides, which requires a paid plan and, for Team and Enterprise, an admin who has switched it on.